The `/oss-review` skill in Anthropic's claude-for-legal ip-legal plugin names SSPL, BUSL, Commons Clause, Elastic License and Confluent Community as non-OSI licenses posing as open source. These are source-available licenses that restrict commercial use, competing-service use, or both. The skill says to read the license and not rely on GitHub's "open source" badge. It adds a related warning about license changes: if a prior version was permissive and the current version is source-available, the pinned version matters.